**Decision guide: does HeyGen's HyperFrames plugin cover a given video task?**

Someone browsing the Claude plugin marketplace on claude.com for a video tool can check a task against what HeyGen says its HyperFrames plugin covers. The questions below follow HeyGen's marketplace listing.

*Will the video be written as HTML?* This is the starting test, because HeyGen's short description of HyperFrames is "Write HTML, render video."

*Does the task start from a website?* HeyGen includes website-to-video capture among the areas that the plugin handles.

*Is speech or on-screen wording needed?* Voiceovers and captions both appear in HeyGen's list.

*Should the picture respond to sound?* The listing names audio-reactive visuals.

*Is animation involved?* HeyGen names GSAP and runtime adapter animations.

*Does the work involve compositions?* They are the first item in HeyGen's list of what the plugin covers for HyperFrames.

As an example, a person who wants to turn a website into a video with narration and captions would find three matching items in HeyGen's description: website-to-video capture, voiceovers and captions. A person who wants animated visuals that react to an audio track would find two: the animations and the audio-reactive visuals. In both cases the match rests on the description from HeyGen, the plugin's maker.